A newsroom's editing assistant turns Claude's effort down for headline tweaks after a long rewrite. It works on one model, but the desk still running Claude Fable 5 gets a 400 error even though the beta header is present.

The assistant relies on per-message effort, a beta feature that sets a new level through a system message, and Claude Fable 5 lacks it. Unsupported models return:

```
output_config.effort requires a model that supports per-turn effort; this model does not
```

Amazon Bedrock words the failure differently. There, unsupported models and also Claude Opus 5 return `Extra inputs are not permitted`. That text matches the ending of the missing-header error, so on Bedrock the developer should check the model as well as the `mid-conversation-output-config-2026-07-01` value. Moving the desk to a supported model, such as Claude Fable 5.1, removes this cause.